The pattern `docker compose *`, listed under `sandbox.excludedCommands` in Claude Code's `~/.claude/settings.json`, runs `docker compose` commands outside the Bash sandbox:

```json
{
  "sandbox": {
    "excludedCommands": ["docker compose *"]
  }
}
```

The trailing ` *`, a space followed by an asterisk, makes the pattern match the command with or without arguments. Matching commands have no sandbox limits and can skip the approval prompt, depending on your permission rules and permission mode. Some forms, such as a command chained after another with `&&`, can stay sandboxed.